Reporting on a single Zoom webinar mirrors reporting on a single meeting in the Zoom Meetings API: the same four subpaths hang off a webinar path instead of a meeting path. Webinar participant reports come from `/participants` (`reportWebinarParticipants`), poll reports from `/polls` (`reportWebinarPolls`), the Q&A report from `/qa` (`reportWebinarQA`) and the survey report from `/survey` (`reportWebinarSurvey`). Each is a GET appended to `/report/webinars/{webinarId}`, which by itself gets webinar detail reports as `reportWebinarDetails`, per the Zoom plugin's Meetings reference in anthropics/knowledge-work-plugins.

```http
GET https://api.zoom.us/v2/report/webinars/{webinarId}/polls
```